A multi-turn exchange in which Claude reasoned before answering can be sized ahead of the next question. Rebuild the assistant turn with its `thinking` block first and its `text` block second, turn on adaptive thinking, and hand everything to the token counting method of the Anthropic Python SDK. The `"..."` values below stand for the real content and signature:

```python
import anthropic

client = anthropic.Anthropic()

history = [
    {"role": "user", "content": "Is 221 a prime number?"},
    {
        "role": "assistant",
        "content": [
            {"type": "thinking", "thinking": "...", "signature": "..."},
            {"type": "text", "text": "No, 221 equals 13 times 17."},
        ],
    },
    {"role": "user", "content": "How did you find those factors?"},
]

response = client.messages.count_tokens(
    model="claude-opus-5-6",
    thinking={"type": "adaptive"},
    messages=history,
)
print(response.json())
```

`client.messages.count_tokens` replies in the form `{ "input_tokens": 88 }`, where the number depends on the conversation.